**How to wrap a Zoom Virtual Agent campaign in an Android or iOS app**

These steps follow the recommendations of the virtual-agent skill in the Zoom plugin, a partner-built Claude plugin in the anthropics/knowledge-work-plugins GitHub repository. They combine three of its scenarios: the native mobile wrapper, URL navigation governance and bot-to-agent escalation.

1. **Host the campaign.** Load the campaign URL in a WebView or WKWebView, the embedded web views that let a native app display web content.

2. **Pass in customer context.** Inject what the app knows about the customer, such as `language`, name and profile fields.

3. **Decide where links open.** Open trusted links inside the app. Send external links to the system browser when policy requires it. Write explicit handling for both `target="_blank"` and `window.open`, as the skill advises.

4. **Connect messages to the app.** Route exit messages and handoff messages into native app state, so that the native side of the app reflects them.

5. **Catch the escalation.** A handoff is the move from the bot to a live support agent. Listen for the `support_handoff` payload, which is the signal the skill names for this scenario.

6. **Store the payload.** Persist the `support_handoff` payload to your backend, where it serves to enrich the customer relationship management (CRM) record or the support ticket.

7. **Hand the customer over.** Route the customer into the live support workflow.

Steps 1, 2 and 4 come from the mobile wrapper scenario, step 3 from URL navigation governance, and steps 5 to 7 from bot-to-agent escalation.